**Glossary: model gateway terms for self-hosted Claude Managed Agents**

These terms apply when a self-hosted Claude Managed Agents server sends model calls through a model gateway that you run.

**Credential supplier.** The value of `inference.credentials.supplier`, which says how the server gets the credential it presents to the gateway. For gateways that don't accept one long-lived key, use `oauth_exchange` (short-lived tokens) or `azure` (Microsoft Entra ID tokens checked against the gateway's own app registration). Each comes with its own `credentials` block, which replaces the long-lived key's block.

**Assertion.** A signed statement, usually a JSON Web Token, returned by an HTTP callback that you build. The `assertion` sub-block of `oauth_exchange` gives the callback's `url` and the `auth` the server uses to reach it.

**Exchange.** The second step of `oauth_exchange`, in which your OAuth token endpoint trades the assertion for the access token that goes to the gateway. The `exchange` sub-block holds `token_url` and `grant_type`, for example `urn:ietf:params:oauth:grant-type:jwt-bearer`.

**Principal.** The caller that created the session, as reported to the callback. A single sign-on caller has its `issuer_url` in `issuer` and its subject in `subject`. The server API key appears as `{"issuer": "cma", "subject": "server"}`.

**Scope.** The `azure.scope` setting: the application ID URI or application ID of the gateway's app registration, with `/.default` appended, as in `api://11111111-2222-3333-4444-555555555555/.default`. Naming any other resource would give whoever runs the gateway a token to act as the server there.

**`inference.model_fallback`.** A setting in the server's settings file. A gateway named in `ANTHROPIC_BASE_URL` might reject the server-side fallback field or header; if every turn fails for that reason, set it to `false`.